**Q: I figured any spreadsheet Claude makes for my program plan will have that stock Excel look and I'll be restyling it myself. Is there any point in asking about appearance?**

There is. When you ask Claude for a program planning toolkit in Excel, the design standard can be part of the request, right alongside the content. After listing the sheets you need, add a line about the quality you expect. A sample prompt for a workforce program toolkit ends this way:

"Make this consulting-grade with premium formatting, sophisticated design, and advanced Excel features. Use a professional color scheme—avoid default Excel colors."

That covers three things you can specify: the level of formatting polish, the use of advanced Excel features, and a palette other than Excel's defaults.